**The project delete succeeded, but List chats still returns a conversation related to that project's work. Did something go wrong?**

Nothing has to have gone wrong. Some chats can remain after the Claude Enterprise Compliance API's Delete project endpoint removes a project in the new projects experience. Chats of an upgraded classic project are one case. The delete can remove the cloud session such a chat continued in, but the chat stays and Get chat messages still returns its messages. It can stop taking new messages and lose content that only its session held. To remove the chat, delete it separately:

```
DELETE /v1/compliance/apps/chats/{claude_chat_id}
```

The project delete response does not name the chats it affected. Find the owner's chats through List chats with the owner's ID in `user_ids[]` and no `project_ids[]`.